**Someone told me to "link our account" before sending Claude profile IDs from our cloud providers. Which account do they mean? We're on three clouds.**

It's a different thing on each one. The user profiles that identify your end customers live in an organization, and each cloud gets linked to that organization:

| Platform | What you link |
| --- | --- |
| Amazon Bedrock | Your AWS account |
| Vertex AI | Your Google Cloud project |
| Microsoft Foundry | The organization that holds your Foundry resource |

The Foundry row applies only to deployments hosted on Anthropic. The organization holding the profiles is a Claude API organization, or, for Bedrock and Vertex AI, one on Claude Platform on AWS. On every platform the link has to be in place before you send a profile ID.